**Changed/deleted conflict in a `read_write` memory store**

The conflict "changed in the store, deleted in the sandbox" is resolved in favor of the store. It applies to Claude Managed Agents self-hosted sandboxes (beta) with a memory store attached as `access: "read_write"`, when both events happened since the previous sync. At the next sync, the worker that handles memory on your host writes the store's version back to the sandbox. The agent's deletion is lost, although the tool call that deleted the file succeeded.